The document request explainer was Armanino's first Claude-powered use case. Anthropic's case study on the accounting firm lists four expected benefits: a 65% reduction in time spent writing rejection notes, a 60% decrease in the need for follow-up clarifications, thousands of hours saved across the firm annually, and 90% of users reporting that they feel more confident when using the AI-assisted feature.